Design systems reach Claude by two routes in Claude Desktop on third-party (3P). An admin can share one with the organization as a plugin, and users can add their own in Settings > Design systems. Each design system is a folder of brand colors, type, logos, and rules, given to Claude so that work made with the Design and Slides features follows the brand.